The `:admin` suffix marks a second variant of several Zoom Events classic OAuth scopes (app permissions). In the classic scopes reference of the partner-built Zoom plugin in `anthropics/knowledge-work-plugins`, the scopes for access links, attendee actions, basic events, co-editors and email each appear twice, once plain and once with `:admin`. One such pair is `zoom_events_basic:read` and `zoom_events_basic:read:admin`. Both members of every such pair list the same associated APIs.